A game developer on Claude Max keeps hitting her usage limit while coding in Claude Code. She has $100 USD of monthly API credit from her plan and hopes it will extend those sessions, or pay for the dialogue generator that her studio runs on Claude through a cloud platform.

The credit does neither. API credits included with Max, Ultra, and Team plans exclude three things: Claude Code, extra usage in the Claude apps, and every cloud platform. The cloud exclusion holds even when the Claude Console is used together with that platform. Claiming the credits also leaves her usage limits in Claude and Claude Code exactly as they were.

To put the credit toward the dialogue generator, she would call the Claude API directly from the Console organization linked to her plan, because that usage is covered.